**Effort-only system message: shape and location**

The effort-only system message is what triggers a per-message effort change on the Claude API (beta, select models). It has three parts: `role` set to `"system"`, an empty `content`, and an `output_config` object with the new `effort` level.

```json
{"role": "system", "content": [], "output_config": {"effort": "low"}}
```

This object is an element of the `messages` array, alongside the `user` and `assistant` turns. The `output_config.effort` value at the top level of the request keeps its existing value.